**Claude Opus 5.6 gives estimates that don't fit my team**

*We're a team of four, and I use Claude Opus 5.6 to draft project plans. Its estimates look nothing like what we'd need, and the last rollout plan had no schedule and no waiting time between stages. How do I get something usable?*

When you hand Claude Opus 5.6 a task, its time estimate usually assumes that the model will be the one doing the work, not your engineers. Its plans might also skip timelines and waiting periods, and a rollout is a typical case where those go missing.

The fix has two parts: request a timeline explicitly, and state who will carry out the work. For example: "Include a timeline with the waiting periods between rollout stages. Four engineers on my team will do this work."